`tooling_price` on the claude-for-manufacturing plugin's supplier bid record is the one-time tooling or NRE charge as the supplier stated it. It is `0` only when the supplier wrote that none is needed, and then `tooling_note` quotes that statement. Two companion fields go with it. `tooling_in_unit_price` is true when the supplier folded tooling into the piece price and null when the bid does not say. `tooling_ownership` records who owns the tooling at the end, as stated.